# Contextual Retrieval: Restoring What Chunking Removes

A retrieval-augmented generation (RAG) pipeline splits documents into smaller pieces called chunks, stores them in a retriever database, and searches that database for the pieces relevant to a question. Splitting has a cost. Once a passage is cut out of a report, it loses its connection to the broader document: the chunk still holds its own words, but not its place among the other sections.

Contextual retrieval addresses this loss. The technique, taught in Claude Academy's "Claude with Amazon Bedrock" course, improves the accuracy of a RAG pipeline by having Claude add context to every chunk.

The work happens as pre-processing, after chunking and before storage:

1. Split the source document into chunks.
2. For each chunk, send Claude both the chunk and the original source document, asking for a short snippet of text that situates the chunk within that document.
3. Combine the snippet with the original chunk text. The result is called a *contextualized chunk*.
4. Store the contextualized chunk in both the vector index and the BM25 index, the two search indexes that the retriever uses.

The snippet does not replace the chunk. Both indexes receive the combined text, with the generated context and the original passage together.

A retriever built from plain chunks has only the contents of each chunk to work with. With contextualized chunks, the retrieval system also has information about how each chunk fits into the larger document structure and how it relates to other sections.